**Is the paid speed-up worth paying for?**

Answering that for a Claude API application requires knowing how much of the improvement would have come without spending more. Shown alone, a faster and dearer configuration hides what the other changes contributed. Putting it next to the best configuration that stays at or under today's cost exposes the difference that money makes. So once a paid lever has been measured, two results appear side by side: best at no more than today's cost, and best within the cost limit.